A university's research computing group has four plugin collections for Claude Desktop on 3P, and each one signs people in differently. Tomás, who writes the configuration, wants one setting that covers them all.

Each collection is a plugin marketplace (a `marketplace.json` catalog), and each entry's `credentialKind` tells Claude Desktop what to send:

- The open collection needs no sign-in, so it keeps the default, `"anonymous"`, which sends no credential.
- Researchers read the lab repository through their own accounts, so it gets `"userGit"`. Claude Desktop sends the credential from the user's git credential helper, as HTTP Basic for a `url` source.
- A script issues the token for the third, so it gets `"credentialHelper"`, and Claude Desktop sends what the helper prints.
- The fourth is a `url` marketplace on their gateway. `"inferenceCredential"` sends that server's existing credential, and it also suits one on a bootstrap server.